**Concurrent HD limits in the Zoom Video SDK for Web**

The concurrent HD limits of the Zoom Video SDK for Web cap how much high-definition video is handled at the same time. According to the Video SDK Web reference in the partner-built Zoom plugin (anthropics/knowledge-work-plugins), the maximum is 2 concurrent 720p subscriptions and 1 concurrent 1080p render. A subscription at a given quality is made by calling `attachVideo()` on the media stream with a `VideoQuality` value such as `VideoQuality.Video_720P`.